A `403` that carries a listed code in the Claude Tag API belongs to the access errors. The settings and channel errors use `400`, apart from the `404` of `environment_not_found`. Should an unfamiliar code turn up, fall back on the HTTP status. When reading documented message text for this beta, which is limited to Claude Enterprise organizations, take braces as a variable part, as in "adding {repositories, Plugins, credentials, or domains}", and read the word "place" as a channel or workspace.